The head of talent at a hospital group has a recruiting team that already relies on Metaview's AI agents. A colleague suggests bringing Claude into the hiring work too, and she asks whether that means choosing one tool over the other. Metaview's listing in the Claude marketplace presents the two as used together. Its wording is: "Use Claude alongside Metaview's AI agents to turn every conversation and signal into faster, better hiring decisions." The promise of faster and better decisions is the listing's claim. The connection comes from the Metaview plugin, which the listing says brings Metaview's hiring intelligence into Claude. Her team adds it with the "Add to Claude" link on the Metaview page at claude.com.